An agent session that runs code is not charged twice for its time. In Claude Managed Agents, you are not billed for code execution container hours on top of the session's own time-based charge, because that charge takes over from the container-hour model. It is named session runtime, it counts time in the `running` status, and its price is $0.08 USD per session-hour outside Amazon Bedrock, where AWS sets the bill.